Years ago, someone on Amira's infrastructure team tightened the SSH server on a shared build machine. Ordinary terminal logins never suffered, but now a developer's SSH remote session in Claude Desktop fails during setup with the card `<host> allows too few SSH sessions per connection`.

Under **View details**, the code is `[SESSION_LIMIT]`. Amira fixes it by raising `MaxSessions` in the host's `sshd_config`, for example to OpenSSH's default of 10:

```text
MaxSessions 10
```

She then reloads the SSH server.

Some hosts must keep their lower limit. In that case the host's configuration stays as it is, and the change is on the developer's side: Claude Desktop should use the device's OpenSSH client for the connection.